**What comes first and last when replacing Claude's identity provider**

Automatic user syncing is wound down before single sign-on (SSO) is touched. Where applicable, the administrator of a Claude or Claude Console organization first disables SCIM provisioning pushes from the current provider, next sets provisioning mode to "Invite only", and then deletes the SCIM directory. After that come three steps with no such condition: deleting the SSO connection, verifying the deletion, and setting up the new provider for SSO and provisioning. Provisioning is re-enabled last, if applicable. These seven steps make up the identity provider (IdP) switch for organizations with SSO already configured.